Requests to a retired or deprecated Claude model either fail already or will fail once its retirement date passes. For that reason, a file in a pull request that references `claude-sonnet-4-5`, `claude-sonnet-4-0`, `claude-opus-4-1`, `claude-opus-4-0` or any `claude-3-*` ID gets flagged as must-fix. Those IDs are the examples, and the flagging is the instruction, that the Claude Cookbooks `model-check` command (`.claude/commands/model-check.md`) gives to Claude.